**Q: PayPal, Stripe, Square: what does report-builder use each one for?**

The report-builder skill in Anthropic's small-business plugin lists what each payment processor is good for in a report. PayPal is good for settlements, fees, disputes and transaction detail. Stripe is good for settlements, fees, refunds and subscription revenue. Square is good for in-person sales, per-location splits and tips. PayPal and Stripe share settlements and fees, but the list credits disputes to PayPal and subscription revenue to Stripe. The skill pairs the list with a warning about double counting, since a Shopify order settled through Stripe appears in both of those systems.